**Handling a held message from another session**

A message sent by another Claude Code session can be held, and it can expire if nobody answers it; Claude Code shows a notice when that happens. In VS Code, the user answers such a message with one of three buttons, labeled Deny, Deliver and Always deliver. The expiry notice and the buttons were both new in version 2.1.333, dated November 30, 2026.